Two accountants on a Team plan compare screens. Hannah built a month-end close plugin for Claude and wants to see how widely the firm uses it. Her colleague Raj, who received a different plugin through a share, wonders why its page shows no company numbers at all.

On Team and Enterprise plans, the organization usage figures, such as Adoption (people who used the plugin in the last 30 days) and Activity (runs in the last 30 days), depend on how a plugin reached you. For a plugin Hannah made, its page shows the figures for its published copy, and only when that copy is live in her organization. Until then, she shouldn't expect them. For a plugin someone shared with Raj, the page doesn't show the organization figures.